**One telemetry setup for every Claude Code user**

Marisol administers developer laptops at a retailer. Her wiki page asks eighty engineers to paste export lines into their shell profiles, and many never did, so her Claude Code usage charts are full of gaps.

The Claude Code managed settings file solves this, because administrators can use it to configure OpenTelemetry for all users. The variables go in its `env` block:

```json
{
  "env": {
    "CLAUDE_CODE_ENABLE_TELEMETRY": "1",
    "OTEL_METRICS_EXPORTER": "otlp",
    "OTEL_LOGS_EXPORTER": "otlp",
    "OTEL_EXPORTER_OTLP_PROTOCOL": "grpc",
    "OTEL_EXPORTER_OTLP_ENDPOINT": "https://collector.example.com:4317",
    "OTEL_EXPORTER_OTLP_HEADERS": "Authorization=Bearer example-token"
  }
}
```

This example enables telemetry, sends metrics and events over OTLP with gRPC, and supplies a bearer token. Marisol substitutes her own collector address and token. One exception applies: if **OTLP endpoint** is set under **Telemetry & updates** in the Enterprise Admin Console, terminal sessions that export there keep using the console's collector.